An admin tool that shows every container template in Claude Managed Agents (beta), such as one for data visualization and another for web development, has to read the results page by page. These templates are called environments. The tool lists them with `GET /v1/environments`, using `limit` and `page` to paginate. To open the details of a single entry, it sends `GET /v1/environments/{id}`, and to add a new template it sends `POST /v1/environments`.